**True or false: the Claude API Java quickstart**

Judge each statement against this `QuickStart.java`, which uses the Anthropic Java SDK.

```java
import com.anthropic.client.okhttp.AnthropicOkHttpClient;
import com.anthropic.models.messages.Message;
import com.anthropic.models.messages.MessageCreateParams;
import com.anthropic.models.messages.Model;

static void main() {
    var client = AnthropicOkHttpClient.fromEnv();

    var params = MessageCreateParams.builder()
        .model(Model.CLAUDE_OPUS_5_6)
        .maxTokens(1000)
        .addUserMessage("What is a sourdough starter?")
        .build();

    Message message = client.messages().create(params);
    for (var block : message.content()) {
        block.text().ifPresent(textBlock -> IO.println(textBlock.text()));
    }
}
```

**1. A class declaration was lost when the file was copied.** False. The file is complete: four imports followed directly by `static void main()`.

**2. JDK 21 meets the quickstart's requirement.** False. The quickstart calls for JDK 25 or later.

**3. All four imports come from one package.** False. `AnthropicOkHttpClient` is in `com.anthropic.client.okhttp`, while `Message`, `MessageCreateParams` and `Model` are in `com.anthropic.models.messages`.

**4. The question can be supplied as an ordinary string.** True. `.addUserMessage("...")` turns it into a user turn, with no role written by hand.

**5. `client.messages().create(params)` returns the answer as a string.** False. It returns a `Message`, whose `content()` holds content blocks. The loop calls `block.text().ifPresent(...)` so that `IO.println` runs only for text blocks.

**6. `Model.CLAUDE_OPUS_5_6` selects `claude-opus-5-6`.** True.

**7. That constant is written identically in the other Anthropic SDKs.** False. PHP keeps the upper-case name as `Model::CLAUDE_OPUS_5_6`, and Ruby keeps it as `Anthropic::Model::CLAUDE_OPUS_5_6`. Rust switches to PascalCase with `Model::ClaudeOpus5_6`.